Adding a credential to a Claude Tag bundle means a `POST` to `/v1/organizations/claude_tag/bundles/{bundle_id}/credentials`, and enumerating the bundle's credentials means a `GET` on the same path. With Anthropic's Rust SDK, the first call resolves to `BetaClaudeTagBundleCredential` and the second to `Page<BetaClaudeTagBundleCredential>`. The methods are `create(CredentialCreateParams)` and `list(CredentialListParams)`, both available in beta on `client.beta().organization().claude_tag().bundles().credentials()`.

```rust
// params is a CredentialListParams
client.beta().organization().claude_tag().bundles().credentials().list(params).await
```